With async tools enabled, an agent in Claude Managed Agents (Anthropic's hosted agent service) is free to continue its task and answer incoming messages while its tool calls are still in progress. Approvals become narrow as well: a pending approval holds the call it was raised for and nothing else. The general advice is to turn async tools on for a new agent. They can add cost, however, and some situations call for leaving them off, so a developer should know that they can be switched off again.